A classroom aide asks whether she may read the passage aloud to two children who struggle to sound out words, and whether that instruction belongs on their worksheet. Anthropic's `k12-lesson-differentiation` skill, in its English language arts reference, accepts read-aloud or partner-reading permission as a scaffold for below-level students, with conditions. The permission is teacher-side and is not embedded in the worksheet. It is appropriate as an access bridge for students with decoding gaps who are receiving phonics intervention separately, and it is not a substitute for that intervention. The limit follows from the skill's position that decoding and fluency are hard prerequisites for comprehension, so the prerequisite need is met by intervention delivered separately.